Stripe, Cloudflare, Google, Intercom and YouTube are the third parties whose cookies Anthropic lists as necessary on its websites, which means they cannot be refused. Stripe's `__stripe_mid` is a security cookie lasting 1 year. Cloudflare provides two security cookies, `__cf_bm` (30 minutes) and `cf_clearance` (1 year). Google contributes various cookies for functionality and security on google.com, with various lifespans.